**We use async tools with tool result clearing on the Claude API. A long job finished a while back, so I expected its results to become clearable. Do they?**

They don't. With async tools, you can answer a tool call with `status: "running"`, and the `clear_tool_uses_20250919` strategy of context editing (beta, header `context-management-2025-06-27`) never clears a call answered that way. The exemption outlasts the job: none of that call's results are cleared, even after the call has ended.

Such a call is also left out of the strategy's counting. It isn't counted for `keep`, and it isn't counted for a `trigger` expressed in `tool_uses`. Its tokens stay in the prompt, so plan your context budget knowing that this strategy won't recover the space those async calls and their results occupy.